**Do I get anything besides the SQL from `/write-query`?**

Yes. The `/write-query` skill in Anthropic's Data Analyst plugin tells Claude to present four things. First comes the complete query in a SQL code block with syntax highlighting. A brief explanation follows, covering what each section or CTE (a named step in a WITH clause) does. Performance notes are included if relevant, such as expected cost, partition usage and potential bottlenecks. Last are modification suggestions, which show how to adjust the query for common variations like a different time range, a different granularity or additional filters.